To manage a Slack channel's Claude Tag setup as code, use the Anthropic Terraform provider. Its only official source address is `anthropics/anthropic`, and it is in public beta. A channel can be described in two ways: by what it stores, or by what applies in it, which is the view given with `include_inherited`. The resource that models such a channel is named `anthropic_beta_claude_tag_slack_channel`.